Find-and-replace is enough for two of the breakages in upgrading the `anthropic` Python SDK from 0.x to 1.x, as long as it covers imports as well as later uses. In `anthropic.lib.tools.agent_toolset`, code that referred to `READ_MAX_BYTES` now refers to `DEFAULT_MAX_FILE_BYTES`. In `anthropic.types.beta`, mentions of `BetaBase64PDFBlockParam` switch to an identical type called `BetaRequestDocumentBlockParam`.

```python
from anthropic.lib.tools.agent_toolset import DEFAULT_MAX_FILE_BYTES
from anthropic.types.beta import BetaRequestDocumentBlockParam
```